Running `docker compose logs sandbox` shows the log of the workers in the self-hosted Claude Managed Agents Compose stack, the components that run each session in its own sandbox container. Use it when an agent replies to a message but its tool call never finishes. That pattern means no worker is polling the environment.

```bash
docker compose logs sandbox
```